`client.beta.organization.claude_tag.bundles.targets.delete` accepts two IDs in different ways. The Bundle target's `btgt_` ID, which names one attachment to a Slack channel or workspace, is the positional argument. The `capp_` ID of the Claude Tag Bundle, a named set of access for Claude, goes in the `bundle_id` keyword. The call detaches the Bundle from that one place, and other attachments keep granting access. Python SDK, beta Claude Tag API, Claude Enterprise organizations only:

```python
client = anthropic.Anthropic()

deleted_target = client.beta.organization.claude_tag.bundles.targets.delete(
    "btgt_011CZkZpBv9yQd6wKhAr8MnU1CZkZwPd5fSj8tMxUr3ZcH",
    bundle_id="capp_011CZkZjLP1cWxj5EtMmdgbq",
)

print(deleted_target.bundle_target_id)
```